**Q: We've had a Console Admin API key for ages. Now that the Safety Cases API is available to our org, that key should just start working with it, right?**

It won't. On Claude Platform, what counts is when the key was created. A Console Admin API key receives access to the Safety Cases API (the beta part of the Compliance API for listing, reading, and responding to Safety Cases from Anthropic) only when it is created during the time the API is available to your organization. A key that predates availability never picks up the access, so waiting doesn't help. Have an organization admin create a new one.

Check which organization you're in, too. Keys that belong to a test organization don't get Safety Cases API access.